For some research preview MCP tunnels in claude.ai, the response to any leak ends the tunnel for good, because archiving can't be undone. Before archiving, an Owner opens the **Tunnels** page and uses **Manage keys** under **Tunnels API** to revoke every active Tunnels API key. Next, the Owner goes to **Organization settings > Connectors** and removes the custom connectors aimed at the tunnel domain. Your Anthropic account team is notified after the archive. This procedure applies when the banner reads "This is a beta tunnel."